**Benchmarking Sonnet against Haiku for extraction**

*I'd like to run the same invoice schema through every Sonnet and Haiku version that can handle it, then compare results. I think that's one model per family, the latest. Correct?*

The set is larger: six models. Structured outputs, which make Claude's response follow a JSON schema that you send with the request, are supported on two Haiku models and four Sonnet models.

Haiku:
- `claude-haiku-5-5`
- `claude-haiku-4-5-20251001`

Sonnet:
- `claude-sonnet-4-6`
- `claude-sonnet-5`
- `claude-sonnet-5-5`
- `claude-sonnet-5-6`

In the Anthropic Python SDK, the ID goes in the `model` argument of `client.messages.parse()`, and your Pydantic schema class goes in `output_format`. The Haiku 4.5 ID includes its date suffix, `20251001`.